For the normative record that a Model Context Protocol feature is Deprecated, the places to cite are the feature's own deprecation notice and the changelog entry. The single page that lists every Deprecated feature is the canonical overview of what is leaving and when, but it is derived from those records and kept in line with them, with no normative weight itself. SEP-2596, created 2026-04-17 and Final, assigns this non-normative status to the deprecated registry, `deprecated.mdx`.